**A launch review in the Product Legal plugin for Claude turned up an issue with one feature, and a single line about it isn't enough. Can the plugin go deeper?**

It can, through the feature-risk-assessment skill. That skill in the Product Legal plugin performs a deeper risk assessment of a single feature or product area, and it is intended for your situation: the launch review found something that needs more than a line item. The analysis is structured, and it covers what could go wrong, how likely that is and how bad it would be. Where launch-review is a full review of the launch, feature-risk-assessment narrows in on one feature or area.